**Q: Compiler settings always trip me up. Can someone share a working tsconfig.json for an MCP client written in TypeScript?**

Here is the one used by the Model Context Protocol (MCP) "Build an MCP client" tutorial for the TypeScript MCP SDK 2.0.0 or higher. It belongs in the project root:

```json
{
  "compilerOptions": {
    "target": "ES2022",
    "module": "Node16",
    "moduleResolution": "Node16",
    "types": ["node"],
    "outDir": "./build",
    "rootDir": "./",
    "strict": true,
    "esModuleInterop": true,
    "skipLibCheck": true,
    "forceConsistentCasingInFileNames": true
  },
  "include": ["index.ts"],
  "exclude": ["node_modules"]
}
```

The compiler targets ES2022 and uses `Node16` for both modules and module resolution. It includes `index.ts`, excludes `node_modules`, and writes output to `./build`, so the compiled client is `build/index.js`. The `Node16` value is a compiler setting, and the tutorial still requires Node.js 24 or higher.